Students using Amara's tutoring agent complain that yesterday's conversation is gone when they come back. Her cluster scales down overnight, and the containers running the Claude Agent SDK come up fresh each morning.

Session transcripts live on the container's local disk by default, and that disk is lost on a restart, a scale-down or a move to a different node. Any session a user expects to resume needs its transcript mirrored to durable storage through a `SessionStore` adapter, which connects the SDK to her storage. Example adapters exist for an object store, a key-value store and a database, and a conformance suite is available for testing one she writes herself. In Python, she resumes by session ID with the store attached:

```python
async for message in query(
    prompt=user_input,
    options=ClaudeAgentOptions(
        resume=session_id,
        session_store=session_store,
    ),
):
    ...
```

Here `session_id` is looked up from her database by student.